**MCP File Uploads Working Group: transport and sessions excluded**

The File Uploads Working Group of the Model Context Protocol (MCP) does not change the transport layer, and it does not change the session model. Its charter places both out of scope. The group's specification work is instead about file input descriptors on tool and elicitation schemas, the wire encoding for file content, and what hosts are required to do when handling files.